**Q: A client who reaches Claude through our product wrote in asking for the Cyber Verification Program. I've never handled this. What do I give them?**

Give them a link to the Verification Portal. The Cyber Verification Program is one example of an Anthropic program that an end customer, meaning a customer who uses Claude through your product or platform, may want to use through your platform. Whenever an end customer wants to use such a program that way, your part is to send the end customer a link to the Verification Portal. Anthropic's guidance on Claude API user profiles covers this task under the title "Send an end customer a link to the Verification Portal."